**Decision guide: approve, deny, or set a limit directly?**

A Claude Enterprise member has a `pending` request for a higher spend limit, and you are handling it through the Spend Limits API. All three write options below need an Enterprise Admin API key with the `write:spend_limits` scope.

**Approve when you want to raise the limit and close the request.** Call `POST /v1/organizations/spend_limit_increase_requests/{id}/approve`. It writes the very per-user spend limit row that `POST /v1/organizations/spend_limits` would write, and it resolves the request too.

**Set the limit directly when you only want to change the cap.** `POST /v1/organizations/spend_limits` updates the member's per-user limit but does not transition a pending request. That matters because a member may have just one `pending` request at a time, and a pending request is the only thing that blocks a new one. To resolve the request, use the approve endpoint.

**Deny when you are declining.** `POST /v1/organizations/spend_limit_increase_requests/{id}/deny` moves the request to `denied`, which is terminal, as `approved` is. The member can submit a fresh request right away, and any admin can still lift that member's limit directly later.

**Decide who tells the member.** Unless told otherwise, Anthropic sends an email when a request is approved or denied. If your internal tool already posts the result to the member, include `suppress_notification: true` in the approve or deny call.

When auditing history, do not read every `approved` request as an explicit approval click. That status also results from another admin action that raised the member's limit, or from Anthropic support raising a limit for the organization.